**The Tunnels API and the older Admin API tunnel endpoints**

The Tunnels API at `/v1/tunnels` supersedes the Admin API endpoints at `/v1/organizations/tunnels` in the Claude API. The older Admin API endpoints have not been removed outright; they remain available during a migration window. The replacement, which handles MCP (Model Context Protocol) tunnels, is in research preview, requires the `anthropic-beta: mcp-tunnels-2026-06-22` header, and may change without a deprecation period.